Hana maintains an open-source library, and her Mac has collected many old working copies of the repository from past Claude Code agent runs. She would like them gone, but she worries about losing a change that never left her machine.

The MSApps Mac Agent Hygiene plugin, listed in the Claude marketplace, handles these copies, which git calls worktrees. Its listing states that it "reaps stale git worktrees that are clean and already pushed." Reaping here means removing them, and the description sets three conditions. The worktree is stale, it is clean, and its work has already been pushed. A worktree with unpushed work falls outside that description.

Hana can ask with the phrase "remove old worktrees" or "stale worktrees", both of which the plugin's mac-agent-hygiene skill is meant for. She can also run `/hygiene-status` to see stale worktrees in a snapshot.